**Describing an autonomous helper without drafting its prompt**

A game studio's build engineer wants his Claude Code plugin to include a helper that analyzes asset files on its own. He can say what it should do but has never written a system prompt.

Such a helper is an agent, a component for autonomous tasks. In Phase 5 of `/plugin-dev:create-plugin`, from the plugin-dev plugin, Claude loads the agent-development skill and uses another agent, agent-creator, for the drafting. Claude gives agent-creator a description of what the new agent should do. Agent-creator generates three things: an identifier, a whenToUse with examples, and a systemPrompt.

Claude then creates the agent markdown file with frontmatter and the system prompt, and adds an appropriate model, color and tools. The last step is validating the file with the validate-agent.sh script.